Letting AI agents securely access, query and reason over enterprise lakehouse data is the stated purpose of a server that Dremio provides. The route to the data, by Dremio's account, is its unified semantic layer. The server uses the Model Context Protocol (MCP), and Dremio makes this claim for it in the Dremio Cloud listing in the Claude marketplace.